**Q: I assumed plugins in claude.ai were simply on or off for the whole org. Is there anything in between?**

There is. In **Organization settings > Plugins & skills**, an Owner of a Claude Team or Enterprise organization sets availability plugin by plugin, choosing one of four options:

* Hidden
* Available for members to install
* Installed for everyone
* Required

So you could hide one plugin, leave a second for members to install if they want it, install a third for everyone, and mark a fourth as required. These settings apply to members using claude.ai and Cowork. You make the choice from the **Inventory** tab, or from the **Plugins** page if your **Organization settings** shows separate pages under a **Library** group.